**Getting a reply before a tool finishes**

While a deploy tool is still running, a user can ask the agent to draft a release note, and the draft may come back ahead of the deploy's result. Async tools in Claude Managed Agents (beta) make this possible on a supported model. An early reply is permitted but not guaranteed: different event sequences are equally valid, so client logic can't assume that the response precedes the result. The request travels as a `user.message` event, and the reply appears as an `agent.message` event.